**Settings are switched off, but remembered notes still load**

Lena hosts a tutoring agent for several language schools in one shared container, using the Python Claude Agent SDK. She told the agent to ignore settings files, yet notes saved during one school's sessions still shape answers for another school.

Passing `setting_sources=[]` (`settingSources: []` in TypeScript) skips user, project and local settings, but that alone is not enough. Auto memory, stored at `~/.claude/projects/<project>/memory/`, loads into the system prompt regardless of that option. Lena must also set `CLAUDE_CODE_DISABLE_AUTO_MEMORY=1` in the `env` option:

```python
from claude_agent_sdk import ClaudeAgentOptions

options = ClaudeAgentOptions(
    setting_sources=[],
    env={"CLAUDE_CODE_DISABLE_AUTO_MEMORY": "1"},
)
```

These two options are only part of isolating tenants. Each school also needs its own `cwd` and its own `CLAUDE_CONFIG_DIR`, and auto memory is not the only input that loads unconditionally.